Inheriting a setting and erasing it are expressed differently when a Claude Managed Agents (beta) session customizes its agent. Saying nothing about a field keeps whatever the referenced agent version holds. Sending `null`, or `[]` for a list, asks for the session to run without that setting. The platform grants that request every time for `system` and `skills`, refuses it every time for `model`, and grants it for `tools` and `mcp_servers` only if nothing remaining in the session depends on them. These rules govern the fields of the `agent_with_overrides` object passed as `agent`.